Claude's multilingual support does not perform identically in every language. Capabilities are particularly strong in widely spoken languages, and Claude still keeps meaningful capabilities in languages that have fewer digital resources. Anthropic publishes benchmark scores for a limited set of languages on Claude Fable 5.2, Claude Opus 5.6, Claude Sonnet 5.6 and Claude Haiku 5.5, but Claude is capable in many languages outside that set. Developers should run tests in whichever languages their own use cases involve.